Between simulation runs, a robotics-tuning agent on the Claude API rewrites an earlier message to hold the newest sensor readings. The developer accepted that this restarts the prompt cache and assumed nothing else was at stake.

On models that run the preserved-thinking check, more is lost. Each thinking block, the model's earlier reasoning, is tied to the conversation that produced it. Editing `system`, `tools` or earlier messages invalidates that reasoning along with the cache.

The same edits cause both problems, so one discipline prevents both. Keep `system` and `tools` fixed for the session, and treat `messages` as append-only: new readings go in a new message.

Four things are outside the check: `cache_control` markers, `effort`, `max_tokens` and `tool_choice`. Changing top-level `effort` still restarts the cache. The set of checked models changes with releases; the Preserved thinking documentation has the current list.